Repeating the alias is harmless, but running it late is an error. An application on `anthropic` Python SDK 1.x that redirects `httpx` to its fork `httpx2` gets a `RuntimeError` if either `httpx` or `httpcore` was imported beforehand, whereas a second call does nothing. For that reason the redirect occupies the first lines of the entry point, after which `httpx.Client is httpx2.Client` holds. The function is `httpx2.alias_httpx()`:

```python
# entry point: nothing above these lines
import httpx2

httpx2.alias_httpx()

import httpx
```